**`claude --model 'claude-sonnet-4-6[1m]'`**

This command starts a Claude Code session on Sonnet 4.6 with the 1 million token context window. It is the way to use that variant on Pro, Max, and Ultra plans. The `[1m]` suffix names the 1M variant, without which Sonnet 4.6 doesn't reach that window. On all three plans the variant requires usage credits, and its tokens are billed to them.

```bash
claude --model 'claude-sonnet-4-6[1m]'
```